**Can I make agent tokens last an hour on a self-hosted Claude Managed Agents server? And if I shorten the lifetime later, do the tokens already out there die?**

No on both counts. `agent_identity.token_lifetime` (`CMA_AGENT_IDENTITY__TOKEN_LIFETIME`) controls the gap between an agent token's `iat` claim and its `exp` claim, and it can't exceed `15m`. The default is `5m`.

The lower bound isn't a fixed number. It is the value of `limits.mcp_call_timeout` plus `1m`, so raising that timeout also raises the shortest lifetime you can choose.

As for tokens that the server has already sent, each one remains valid until the `exp` it carries. Shortening the lifetime setting doesn't cut those tokens off early, so expect them to be usable until they expire.